How can Claude tell a rule from a decision that must stay with the business owner? The owner's corrections during a walkthrough usually show it. "Hmm, depends" indicates that the step needs an approval gate where the owner chooses, while a firm "no, not that one — we skip anything under USD 50" gives a rule. This way of finding judgment points belongs to `build-agent`, the skill that Anthropic's Small Business plugin uses to turn a repeated task into a reusable skill.